An admin who wants to know what drives token usage of Claude Tag, the Claude product in Slack, can split it five ways: direct messages (`dm`), people addressing Claude in channels or threads (`engaged`), watching channels it was asked to monitor (`monitoring`), unprompted responses (`proactive`) and scheduled routines (`scheduled`). The list may grow over time, and usage from outside Claude Tag shows null. The dimension to request is `claude_tag_category`, on the Claude API's beta Get Token Usage By Dimension endpoint.

```
GET /v1/organizations/analytics/usage?starting_at=2026-03-01T00:00:00Z&group_by[]=claude_tag_category
```